**Questions and answers on authentication and caching in API Connections - Automations.app**

*How many skills does the plugin have, and what do they cover?*

The Claude marketplace listing for API Connections - Automations.app describes it as "12 independent API connection skills for secure authentication, validation, field discovery, read-only queries, pagination, sync, caching, quotas, normalization, permissions and credential lifecycle."

*Which skill handles authentication?*

That is `api-auth-method-mapping`. It designs least-privilege authentication for an API connector. Least privilege means granting only the access that a job needs.

*Which authentication methods does it include?*

It includes API keys, bearer tokens, OAuth and vendor-specific methods.

*Does the authentication design involve sharing actual keys or tokens?*

No. The `api-auth-method-mapping` skill is described as doing this design without sharing real secrets.

*Which skill handles caching?*

Caching belongs to `api-cache-and-freshness`. A cache is a stored copy of an earlier result. This skill designs four things for API reports: scoped caching, fresh retrieval, stale-result labeling and invalidation. Stale-result labeling marks a result as out of date, and invalidation stops a cached copy from being treated as current.

*What does the caching design aim to avoid?*

It aims to avoid cross-account leaks, where data that belongs to one account reaches another.

*What do the two skills have in common?*

Both produce designs, and the description of each ends with something that the work excludes. For authentication that is the sharing of real secrets, and for caching it is leaks across accounts.